Capitec Pulse is the South African bank Capitec's system for working out why a client is calling before the call connects. Clients call from inside the Capitec app, already logged in, over a voice service built on Amazon Connect. A caller takes seven seconds to move through the menu. During that time, agents built mainly on Claude Haiku and Claude Sonnet and running on Amazon Bedrock assemble a picture of what has probably gone wrong, and the person who answers opens with it.